**Used a tool**

Used a tool is a topline metric card (beta) for a Claude directory server in the developer portal. It shows the number of distinct Claude accounts that made at least one tool call (`tools/call`) to the server in the last 30 days. Accounts that merely attempted to connect, or that connected and browsed the tools without calling one, are not counted. The metric was renamed, and its value is usually much smaller than the number the old card showed.